Every thirty seconds, Amara's inventory client asks an MCP server whether anything has changed, and she is tired of the wasted requests. She has heard that a proposal exists for servers to tell clients about updates, and she wants to know how far along it is.

That proposal is SEP-3415, the MCP Events Extension. Among the work items of the MCP Tasks and Events Working Group, SEP-3415 carries the status Final. Peter Alexander, GitHub handle @poita, is its champion and also one of the group's leads. It fits Amara's problem because the group's mission is to define how servers proactively notify clients of state changes, where today clients poll or hold an SSE connection open. To read further, she can go to the Events extension repository, modelcontextprotocol/ext-events.